The Read tool in Claude Code used to have a stub with the text "file unchanged since your last Read", returned when a file was read again without having changed. Version 2.1.317 removed that stub. Reading an unchanged file a second time now returns the file's content.